**Anrok plugin: transaction tools**

The Anrok plugin in the Claude marketplace, which lets Claude read and update Anrok tax data, has four tools for transactions. A tool here is a named operation that the plugin makes available to Claude. The four are:

- `create_or_update_transaction`
- `get_transaction`
- `get_transaction_summary`
- `estimate_transaction_tax`

Creating and updating a transaction share the single tool `create_or_update_transaction`, while two of the others begin with `get_` and one with `estimate_`.